**Billing for Claude Code traffic sent with a gateway credential**

Gateway credential variables and `apiKeyHelper` move Claude Code traffic onto per-token billing. The charge goes to the owner of the credential that the LLM gateway forwards upstream. That owner can be the organization's Anthropic Console account. When the gateway routes to a cloud provider, it can instead be the organization's Amazon Bedrock, Google Cloud's Agent Platform, or Microsoft Foundry account. The developer's claude.ai subscription login isn't used for these requests.